**No hourly or per-model project reports across child organizations**

Hourly buckets (`1h`), minute buckets (`1m`) and an extra breakdown such as `model` are all unavailable when a per-project report spans child organizations through the parent's key. Claude Platform's Usage and Cost Analytics API accepts such a request only with daily buckets or no bucket width, over 31 days or less, and with no other dimension. In parameter terms, `time_bucket_width` is `1d` or omitted alongside `group_by[]=claude_project_id`. These restrictions are specific to the parent organization's key, and they apply on the usage and cost endpoints in the beta identified by `analytics-usage-cost-2026-08-24`.